The Message Batches API is not limited to plain text prompts. This asynchronous, half-price route for Claude Messages API requests accepts vision, tools, caching and most other Messages API features inside its requests. "Most" leaves out a short list: a batched request can't set `stream`, `speed`, `fallbacks` or `max_tokens: 0`, and it can't use async tools, which means the wait tool or `status` on a `tool_result`.